**Seeing the actual manual page**

A field technician is about to service a unit he has not worked on before. He wants the company's written procedure, and he wants to see the manual page itself, since a summary might leave out what the page shows.

The Motherboard connector for Claude covers both needs when his company uses Motherboard, a service knowledge platform for field service teams. Through the connector, Claude can read the company's SOPs, meaning its standard operating procedures. It can also read the exact pages of service manuals and source documents, including their page images. When the technician does not know which document holds the answer, Claude can search service knowledge across all of them. He can describe the problem, have Claude search, and then ask it to read the specific SOP or manual page that turns up.